**Three Ways to Give a Claude Managed Agent a Skill, Compared**

Skills in Claude Managed Agents are filesystem-based expertise that an agent draws on when needed. They reach a session through the agent's `skills[]` array or through a mounted GitHub repository, and the array holds two kinds of entry.

| | Prebuilt Anthropic skill | Uploaded custom skill | Repository skill |
|---|---|---|---|
| Route | `skills[]`, `type` `anthropic` | `skills[]`, `type` `custom` | `github_repository` resource on the session |
| Identified by | Short name: `xlsx`, `docx`, `pptx` or `pdf` | `skill_*` id from the upload | Path `.claude/skills/<name>/SKILL.md` in the repo root |
| Which revision | Optional `version`, pinned or `latest` (the default) | Same as prebuilt | The checked-out branch or commit |

The prebuilt skills handle document tasks, and the short name goes in `skill_id`.

A custom skill is authored by the developer and uploaded to the workspace with `POST /v1/skills`, as a zip or as files. The Skills API has left beta, so `/v1/skills` itself takes no beta header. Attaching the skill to an agent remains a Managed Agents call, which is in beta.

Repository skills need neither an upload nor a `skills[]` entry, but several conditions apply. The path must match exactly, the sandbox must be a cloud one, and the `read` tool, which is on by default, must be available. Discovery is a single scan at session start. These files act as instructions to the agent, so mount only repositories you trust.

A session may have at most 500 skills, counted after deduplication across all agents in a multiagent session. More skills make the sandbox slower to start, so attach only those the agent needs.